Omar writes a script that flags any trace export whose settings changed overnight, and he needs to know which events move the timestamp he is watching. On an Anthropic telemetry destination, `updated_at` is the time of the last change to the destination's configuration or state. He can read it through the `anthropic_beta_telemetry_destinations` data source in the public beta Anthropic Terraform provider.

Changes to `delivery_health`, the most recent delivery results, don't change `updated_at`. An update that sets a header value always changes it, even when the value is the same as before, so his script may flag a destination whose header value is identical.

Workspace changes depend on how they are made. Adding or removing a single workspace on the destination's list doesn't change `updated_at`, while an update that changes the list does. Omar's script will miss the single additions and removals.